`moderate_message`, Anthropic's Python example for content moderation with the Claude API, returns three values: `contains_violation, violated_categories, explanation`. It works from `assessment`, the parsed JSON reply from Claude. The violation flag is read directly. The categories and explanation are fetched with `.get` only when a violation exists, and otherwise fall back to `[]` and `None`.

```python
contains_violation = assessment["violation"]

violated_categories = assessment.get("categories", []) if contains_violation else []
explanation = assessment.get("explanation") if contains_violation else None

return contains_violation, violated_categories, explanation
```